**File mounts and the MCP connector next to GitHub repositories**

File mounting and the MCP connector extend a Claude Managed Agents (beta) session beyond its GitHub repositories. File mounting places files in the sandbox alongside the repositories that the session has mounted. The MCP connector connects more MCP servers, in addition to the GitHub MCP server, which gives the agent additional tools.